**What `gen-test` instructs Claude to do**

`gen-test`, an example custom skill in the skills reference of the claude-code-setup plugin (anthropics/claude-plugins-official), receives its target through `$ARGUMENTS`, the placeholder that holds whatever the user passes to a Claude Code skill. After naming the target, its SKILL.md gives Claude four numbered steps:

```yaml
Generate tests for: $ARGUMENTS
```

```yaml
1. Analyze the source file
2. Identify functions/methods to test
3. Generate tests matching project conventions
4. Place in appropriate test directory
```

The sequence starts with reading the code to be tested and ends with putting the new tests in the right directory.